Python code that works with analytics, spend limits or role-based access control (RBAC) gained generally available methods for all three on 2026-11-02. Anthropic's Python SDK delivered these GA methods together in one release, numbered 2.4.0, which came after 2.3.0 (2026-10-23) and two days ahead of 2.5.0 (2026-11-04).